A mobile journaling app sorts Claude models under a few hard-coded family headings by chopping each model's ID at the hyphens. Any ID that doesn't match a known heading crashes the settings screen.

The Models API already supplies the grouping. Every model in its response has a `line` field naming the model line it belongs to; Claude Opus 4.5 and Claude Opus 4.6 both report `opus`, so they land under one heading. The app should read `line` instead of inferring the family from `id`.

Two cases need handling in the app's code. A model that belongs to no line has `line` set to `null`, which the app could place under an "Other" heading. Anthropic might also add more lines, so the headings should be built from the values returned rather than from a fixed list.